**Q: We deleted a channel, made a new one with the identical name, and now our Claude Tag gateway turns Claude away. What broke?**

A Claude Tag agent's identity is tied to its channel. Deleting and recreating a channel, even with the same name, creates a new agent with a new subject, the token value that identifies the agent. In the Claude Tag custom gateway sample (anthropics/claude-tag-wif-gateway-sample), pinned mappings then stop matching with no other warning. An organization mapping keeps working across recreation.

To fix it, read the new subject from the gateway's authorization log, where the recreated channel's first request is logged as `unmapped_subject`. Check that it starts with your organization's Subject prefix from the **Connect a gateway** dialog, then update `config.yaml`.